# Questions developers ask about `mcp-client` headers

The MCP connector is a beta feature of the Claude Messages API that calls remote Model Context Protocol (MCP) servers without a separate MCP client. These answers cover the header that enables it.

**Where does the beta name go?**
It goes in the request's `anthropic-beta` HTTP header. That is how any Claude API beta feature is turned on. When a request needs several betas, list their names separated by commas.

**Why is there more than one MCP header?**
Every MCP connector header begins with `mcp-client`, and each activates a different version of the connector. Pick one that your platform accepts, and send it next to whatever other betas you use.

**What does each version include?**
`mcp-client-2025-11-20` offers neither pinned tool lists nor images from tools. `mcp-client-2026-09-15` adds pinned tool lists but has no images. `mcp-client-2026-11-21` has both, apart from images that the API leaves out.

**Can I list two MCP headers to get the features of both?**
No, send one. Pairing `mcp-client-2026-11-21` with any other `mcp-client` header makes the request return a 400 error. There is also nothing to gain, because `mcp-client-2026-11-21` already covers pinning.

**What is an example of a useful combination?**
Adding an MCP server partway through a conversation needs `inline-tools-2026-09-15` together with an MCP header that supports pinned tool lists:

```
anthropic-beta: mcp-client-2026-11-21,inline-tools-2026-09-15
```

That line holds two beta names but only one `mcp-client` name. `mcp-client-2026-09-15` could take the first position instead if you don't need images.